The `returns` skill is a file at `examples/support-desk/single_loop/skills/returns/SKILL.md` in Anthropic's GitHub repository anthropics/single-agent-loop-kit. It belongs to the `single_loop/` version of the support desk example for Tamberwick Home, a made-up company, in which the agent runs as a single loop. The skill covers the return policy and how to start a return. Its front matter reads:

```
---
name: returns
description: Return policy and how to start a return. Load when a customer wants to return or send back an item, or asks whether they can.
---
```